**Making `python` and `pip` use the right interpreter in VS Code**

So that `python` and `pip` commands would run with the correct interpreter, Claude Code in VS Code began activating the Python virtual environment automatically. This came with version 2.1.21, released on January 28, 2026, and was marked as a VS Code change. The behavior is configurable through the `claudeCode.usePythonEnvironment` setting.